After swapping in a new service account key file, the maintainer of a hotel review-reply tool finds that requests still go out under the old identity. A look at the startup code shows that a token-fetching function is passed in when the client is created.

The SDK client for Claude Models on Google Cloud (Anthropic managed) looks for credentials in a fixed order and uses the first one it finds:

1. A token provider passed at creation (`token_provider` in Python), meaning a function or token source that returns an access token.
2. A Google credentials object passed at creation (`credentials` in Python; the Go SDK lacks this option).
3. Application Default Credentials (ADC).

A key file named in `GOOGLE_APPLICATION_CREDENTIALS` is an ADC source, so it ranks last. Removing both arguments lets it take effect:

```python
from anthropic import AnthropicGoogleCloud

client = AnthropicGoogleCloud()
```